Between client visits, the owner of a small IT support shop types "how's my pipeline?" to Claude. He may want a one-glance total of open deals, or he may want to know whom to ring today. The three words don't say which.

The lead-triage skill in Anthropic's Small Business plugin treats this bare "pipeline" request as ambiguous for exactly that reason: the owner may be after deal-stage totals rather than a scored call list. Running full scoring and returning a 12-lead ranked list is the skill's example of the wrong response. Instead, it tells Claude to ask a short clarifying question first:

```
User: "how's my pipeline?"
Claude: "Quick pipeline overview (deal stages + total value) or prioritized
         call list for today?"
```

The shop owner can then say which of the two he meant.